A tax preparer receives a question from a client's advisor: a draft plan sells one broad bond fund at a loss and buys another, and the advisor wants to know whether the loss will hold up.

The question reached her because of a rule in the portfolio-rebalance-review skill, part of Anthropic's Claude for Financial Advisors plugin. It tells Claude to flag any proposed sale at a loss paired with a buy of a fund tracking the same or a substantially similar index, for example BND → AGG, for the advisor or tax preparer to confirm. Claude is never to call a pairing safe.

Where the holdings source reports dividend or capital-gain reinvestment, Claude checks it for positions to be sold at a loss, since an automatic reinvestment inside the 30-day window can make the sale a wash sale. Losses reported as already disallowed are mentioned too.